# Design note: tools, MCP and agents in "Claude on Google Cloud"

A team designing an application around Claude may need to decide how Claude reaches outside functionality, how the integration is kept modular, and how the overall system is arranged. The Claude Academy course "Claude on Google Cloud" gives each question its own section.

**Reaching outside functionality.** In "Tool use with Claude," developers extend Claude with custom tools and functions so that it can interact with external functions and APIs. The coverage includes function calling, tool interactions that span multiple turns, batch tool calling and built-in utilities.

**Keeping the application modular.** The Model Context Protocol, or MCP, is introduced as the protocol for building modular AI applications. The "Model Context Protocol" section has learners create custom tools, resources and prompt templates. They also implement both MCP servers and MCP clients and handle the full integration lifecycle. Custom tools therefore appear twice in the course, once under tool use and once under MCP.

**Arranging the system.** "Agents and workflows" supplies architecture patterns for autonomous AI systems. Three patterns are named: parallel execution (also called parallelization), operation chaining and conditional routing. Effective debugging strategies are taught alongside them.

These three areas belong to a wider set of activities. Across the course, learners implement core API features such as streaming and tool use, build systematic prompt evaluation pipelines, learn about RAG (retrieval augmented generation) systems and investigate agent architectures.